**House Style for an Initiation Report**

The initiating-coverage skill, part of the equity-research plugin in Anthropic's anthropics/financial-services GitHub repository, ends with Task 5, Report Assembly. Its reference document calls the report the culmination of the work in Tasks 1-4 and names JPMorgan, Goldman Sachs and Morgan Stanley institutional equity research as the standard to meet. The target is a report that is comprehensive, professional, actionable and publication-ready, so that a client understands the company, its valuation and its risks.

Much of that standard is expressed as rules for sentences. The rule marked critical is to lead with numbers. An illustrative sentence that passes begins "Revenue increased 150% YoY to $250M in Q4 2024", while "The company saw strong revenue growth" fails because it carries no metric.

Seven professional writing standards surround that rule. The writing is front-loaded, with the most important information first. It is data-driven, leading with numbers and metrics, and specific, giving concrete examples in place of generic statements. It is objective, presenting facts and acknowledging risks, yet confident, stating views clearly with supporting evidence. It uses the active voice, as in "We estimate revenue will reach $500M". Finally, it is precise, which means avoiding "might", "could" and "possibly".

Figures follow fixed conventions. Billions take the pattern $X.XB ("$2.5B") and millions $XXXM ("$250M"). The basis of a change is always specified as YoY (year over year), QoQ (quarter over quarter) or CAGR (compound annual growth rate). Small margin changes appear in basis points, such as "500bps". A year carries "A" when it is actual ("2024A") and "E" when it is an estimate ("2025E"), and comparisons are written with "vs.", not "versus".